A browser tab on a developer's own computer can send requests to a Claude Code channel's local HTTP port, even when no other machine on the network can. That gap remains after the server binds to the loopback address `127.0.0.1`, which only keeps remote machines out. Two defenses belong at the top of the request handler: inspect the `Host` and `Origin` headers, and turn away methods other than POST, all before any text is passed to Claude. Channels, MCP servers that feed events to Claude Code, are a research preview requiring explicit enablement on Team and Enterprise.